**Q: I've been building Claude Code plugins for a while, and my next one has to talk to an MCP server over WebSocket. My understanding is that the Plugin Developer Toolkit covers that case and isn't limited to stdio. Have I got that right?**

You have. The MCP server integration skill in the Plugin Developer Toolkit (`plugin-dev`) covers four kinds of MCP server: stdio, SSE, HTTP and WebSocket. A WebSocket server is therefore within its scope, as are SSE and HTTP servers if a later plugin calls for one of those. To bring the skill up, ask something like "how do I set up an MCP server?", which loads the relevant skill automatically.